A verified team that wants to run Claude Mythos 5.2 through Amazon Bedrock can't pick any endpoint it likes, since availability is limited to `bedrock-runtime`. Verified here means approved through Anthropic's verification programs, which is required for Claude Mythos 5.2 on every platform that offers it. On the Claude API the model is `claude-mythos-5-2`, but Bedrock calls for an inference profile ID instead, such as `global.anthropic.claude-mythos-5-2`.